**Q: I assume history.md in a litigation-legal matter reads oldest to newest and starts out blank?**

Neither holds. The `matter-workspace` skill in Anthropic's litigation-legal plugin defines each matter's `history.md` as an append-only event log with the most recent entry at the top, and it arrives already seeded with a dated opening entry:

```markdown
## [YYYY-MM-DD] — Matter opened

Intake completed. Slug: `[slug]`. Status: active.
```

That first entry records that intake was completed, the matter's slug (its short folder name) and its active status. It also has room for initial context worth preserving beyond the main `matter.md` file, such as "Opened in response to inbound MSA draft from [counterparty]." The file that starts empty is `notes.md`.